**A flat JSON layout for managed Linux settings in Claude Desktop on 3P**

To point Linux devices at a gateway with a file you write yourself, list the configuration keys directly in the outermost JSON object:

```json
{
  "inferenceProvider": "gateway",
  "inferenceGatewayBaseUrl": "https://gateway.example.com",
  "inferenceGatewayApiKey": "sk-example",
  "inferenceCustomHeaders": { "X-Tenant-Id": "acme" }
}
```

Spell the names exactly as the configuration reference does, and don't wrap or nest the keys. An object-typed key such as `inferenceCustomHeaders` still holds an object as its value. Claude Desktop on third-party (3P) reads this file at `/etc/claude-desktop/managed-settings.json`.